# Commands and Events in Zoom Smart Embed: A Comparison

The Zoom plugin for Claude includes, in its phone skill, a reference called the Smart Embed Event Contract. It sorts Zoom Smart Embed identifiers into two lists: five core initialization and command messages, and 12 core emitted event types. The table lines up each of the five messages with the events that share its topic, judged by name, and adds the remaining non-call events.

| Topic | Initialization or command message | Emitted event type |
|---|---|---|
| Configuration | `zp-init-config` | none listed |
| Calls | `zp-make-call` | seven call-related events |
| SMS | `zp-input-sms` | `zp-sms-log-event` |
| Contact search | `zp-contact-search-response` | `zp-contact-search-event` |
| Contact match | `zp-contact-match-response` | `zp-contact-match-event` |
| Saving a log | none listed | `zp-save-log-event` |
| Saving notes | none listed | `zp-notes-save-event` |

The two contact rows show the closest match between the lists. Contact search and contact match each appear once as an event and once as a command, and in each case the two names differ only in the last word. The form ending in `-event` is something Smart Embed emits, while the form ending in `-response` belongs to the command messages.

Outside the calls row, the right-hand column holds five events: one for SMS logging, two for contacts and two for saving. Added to the seven call events, they account for the total of 12.

Both lists are labeled "core", and the contract allows for event types that a handler does not recognize. For resilience, it says that an unknown event type should go into structured logs instead of producing a hard failure.